An engineer changed cloud permissions on Friday for the bucket behind a restaurant-menu translation tool. On Monday the Claude Console shows the same status as before, and the time of the last check hasn't moved. His teammates read the unchanged screen as good news.

It proves nothing either way. The bucket is customer-owned storage for Enterprise Frontier Safeguards (EFS), a beta feature. Once a day, Anthropic checks each bucket that a workspace uses or that shows **Draining**. When that daily check is inconclusive, both the status and the last-checked time are left alone, even if the bucket has stopped working. A bucket can therefore keep showing **Active** while broken. The engineer should compare the last-checked time with the time of his change. If the last check predates the change, the status says nothing about the new permissions.